**Getting a custom tool's links into application code**

An application built on the Claude Agent SDK may want the links that a tool handed back in `resource_link` blocks, and where it looks depends on the language. For a Python `@tool` handler, the links are in the text blocks of the tool result; that location applies to `@tool` handlers, while a standalone server has a `resourceLinks` key. In TypeScript, the application opens the user message's `tool_use_result` field and reads its `resourceLinks` array.